**Checklist: an edit to a Claude Code subagent file seems to do nothing**

Normally no restart is needed. Claude Code watches `~/.claude/agents/` and `.claude/agents/`, notices a new or edited file within a few seconds, whether you or Claude wrote it, and uses the updated definition on the next delegation. When a change doesn't show, go through these questions.

**Is the file under an added directory?** The `.claude/agents/` folder inside a directory added with `--add-dir` or `/add-dir` isn't watched. Restart Claude Code to load the change.

**Did the session start with `--disable-slash-commands`?** Such sessions don't watch the agent directories at all, so they need a restart as well.

**Does a managed subagent share the name?** Organization administrators can deploy subagents as markdown files, in the usual frontmatter format, under `.claude/agents/` in the managed settings directory. A managed definition takes precedence over a same-named project or user subagent, so Claude Code isn't using the file that you edited.

**Is the agent loaded from a plugin?** The fields `hooks`, `mcpServers` and `permissionMode` are ignored there for security reasons. To use them, copy the agent file into `.claude/agents/` or `~/.claude/agents/`.

**Is the field name misspelled?** If the subagent loaded but one top-level field has no effect, run `claude --debug` in your shell and look for `does not recognize or apply` in `~/.claude/debug/<session-id>.txt`. This check requires Claude Code v2.1.296 or later.